Around 500 pages of information was Anthropic's equivalent for a 200K token context window, the amount of text a model can work with in one go. Anthropic cautioned that getting effective use out of a window that size took some careful prompting. The model offering it was Claude 2.1, which Anthropic had recently launched and called its state-of-the-art model in an article published on December 6, 2023.